**Questions and Answers: Tools, Skills and Learning with Claude Cowork at Zapier**

*What is Claude Cowork?*
It is a product that gives Claude access to local files and lets it complete tasks autonomously. The answers below come from Zapier staff interviewed in Anthropic's customer Q&A on Cowork.

*How did Zapier connect Cowork to services such as Slack and Jira?*
According to Joe Stych, Zapier's Head of Product Marketing, the team mainly used the Zapier MCP server, a client-agnostic server that defines custom tools. Zapier's platform already reaches Slack, Glean, Drive, Jira and thousands of other integrated tools, so this one server served as a single tool for passing through to those services.

*Which skills was Zapier building?*
Skills are reusable instructions. Stych named daily Slack summary workflows, Jira triage skills, and a homepage concepting skill for product marketing (PMM) that addressed voice, positioning and page structure. He said Zapier stored its Skills in local files rather than on Cowork specifically, so they could be retrieved, modified and used headlessly across the organization and across platforms.

*Did anyone report learning new technical abilities?*
Yes. Larisa Cavallaro, an AI Automation Engineer at Zapier, said Cowork had opened doors she didn't expect. She listed pushing code to GitLab, hosting projects on Vercel and working with new file types. She also said her grasp of security standards had reached a level she didn't have after spending four years working in security.